Plain user text with no tool results attached marks a boundary on the Claude API: the budget starts fresh. A developer whose agent on claude-opus-5-6 ended its work because the tokens ran out can send `{ "role": "user", "content": "Continue." }` to cross that boundary. One caveat holds today, which is that prior turns still in the context keep counting against the countdown. Everything the model does in response to such a message, over one request or several, is an agentic turn (or agentic loop), the unit covered by a task budget in the beta with header `task-budgets-2026-03-13`.